**Q: For the final check in plugin-dev's multi-stage command pattern, I recall the user can tweak one setting without restarting the whole thing. Do I have that right?**

Yes, the Modify option does that. In the multi-stage workflow template from the plugin-dev command-development skill, the confirmation stage of the Claude Code slash command first shows a summary of all selections. It then calls the AskUserQuestion tool with three options:

```markdown
Use AskUserQuestion for final confirmation:
- header: "Confirm"
- question: "Does this configuration look correct?"
- options:
  - Yes (Proceed with setup)
  - No (Start over)
  - Modify (Let me adjust specific settings)
```

Yes proceeds with setup, and No starts over. If the user picks Modify, the command asks which specific setting to change. The last stage then executes setup from the confirmed configuration.